**Editing Claude's Softr work after the conversation**

"Nothing is locked into the chat" is how Softr's Claude marketplace listing describes what happens to the things Claude builds. A user and their teammates can carry on editing in the visual builder, because Claude's output shows up in Softr Studio just as hand-made work would. The claim applies to everything Claude creates through the Softr connector.